Nonstandard schema keywords, meaning keywords outside JSON Schema, mostly cause a 400 error when Claude Opus 5.6 receives them with structured outputs or strict tool use. Delete them, and rewrite `nullable` as an `anyOf` holding the original schema and a null type:

```json
{"anyOf": [{"type": "string"}, {"type": "null"}]}
```

Make tool schema changes in new conversations if possible. A changed schema counts as an edit under the prefix check, which verifies that the system prompt, tools and messages before a returned thinking block are unchanged. By default, failing that check returns a 400 error.